More reliable, testable code was the outcome Anthropic reported when one of its teams dropped a routine it summed up as "design doc → janky code → refactor → give up on tests". The replacement had three parts: requesting pseudocode from Claude, steering it through test-driven development, and checking in from time to time. That team was Security Engineering, and the account appeared on July 24, 2025 in "How Anthropic teams use Claude Code".